Some workloads send the Claude API a wholly different prompt each time, such as a one-off text placed at the very start with no shared instructions ahead of it. If the opening 1K tokens never repeat between requests, a later call has nothing to match. Caching would add the premium charged for cache writes and yield zero reads. The right setting for this traffic is no caching at all, which means leaving `cache_control`, the breakpoint marker, out of the request.